**The `--worktree` flag with a name that already exists**

The `--worktree` flag (short form `-w`) in Claude Code takes a name and normally creates a git worktree, a separate working directory with its own files and branch, under `.claude/worktrees/<name>/`. If a worktree with that name already exists, Claude Code opens it and does not create a second one.

```bash
claude --worktree feature-auth
```

Running this command twice therefore brings you back to the same `feature-auth` worktree. Reopening does not always succeed: Claude Code may stop with an error that contains `belongs to a different repository` or `is a leftover worktree`.